**Chats, tasks, and Code sessions blocked in Claude Desktop on 3P**

When users of Claude Desktop in third-party inference mode, known as Claude Desktop on 3P, find chats, tasks, and Code sessions blocked on a device, one known cause lies outside the app: the device's endpoint security software. Administrators can follow the troubleshooting guide for that symptom. They can also create a diagnostic report for their Anthropic representative by choosing **Help → Troubleshooting → Generate Diagnostic Report** and clicking **Export to file**.